**Q: Am I right that Anthropic says life sciences companies are already giving advanced AI to working scientists, rather than only talking about it?**

Yes. Anthropic's Enterprise AI Transformation Guide for Life Sciences opens by saying that life sciences organizations are putting frontier AI into the hands of their scientists and regulatory teams. The users it names therefore include regulatory staff as well as researchers. According to the guide, the early movers are seeing real gains in how quickly they can work. That claim is Anthropic's own, and it is made about early movers specifically. The same chapter cites a 2026 Deloitte report in which only 34 percent of healthcare and life sciences companies felt highly prepared to adopt agentic AI.